**Q: Checking my math: a 1080p raw frame from the Zoom Windows Meeting SDK should be a bit over 3.1 million bytes, with Y first. Right?**

That's right. The Zoom plugin's troubleshooting guide works through this case for the YUV420 format, in which a frame is stored as three planes called Y, U and V. For a width of 1920 and a height of 1080, the total is 1920 * 1080 * 1.5 = 3,110,400 bytes. The Y plane comes first and takes 1920 * 1080 bytes, covering positions 0 to 2,073,599. The U plane follows it, and the V plane comes last. Each of those two planes is 960 * 540 bytes, which is half the width times half the height.